The troubleshooting reference of the nextflow-development skill, in Anthropic's bio-research plugin, addresses the case where resume is not working in an nf-core Nextflow run. It advises first checking that the `work/` directory exists, and it shows how to force a clean restart, with the warning that doing so loses the cache:

```bash
# Check work directory exists
ls -la work/

# Force clean restart (loses cache)
rm -rf work/ .nextflow*
nextflow run nf-core/<pipeline> ...
```